**Timetable photos that lose their column headings**

Amara's commuter app lets riders snap the printed timetable at a bus stop and ask when the next bus leaves. Riders zoom in hard on the rows of times, and the headings that separate weekdays from Sundays fall outside the frame. Other riders send shaky shots taken from across the pavement.

Vision in the Claude API's Messages API handles this job: the app sends each photo to Claude Opus 5.6 (`claude-opus-5-6`) as an `image` content block. Results depend on what goes in. A photo should be sharp, without heavy blur or pixelation, and text that matters must be readable and large enough. Enlarging the text by cutting away key visual context is the wrong trade, and here the headings are that context. Amara changes the capture screen to ask for a steady shot, taken close enough to read, with the headings included.